**`unfurlingLink` in the Zoom Chatbot API**

`unfurlingLink` is the operation ID (the identifier of one endpoint operation) for link unfurls in the Zoom Chatbot API. The `chatbot.md` reference in the partner-built Zoom plugin for Claude, part of Anthropic's `knowledge-work-plugins` repository, places it under the "Chatbot Messages" tag with the summary "Link Unfurls". It is a POST request whose path contains two placeholders, `{userId}` and `{triggerId}`:

```
POST /im/chat/users/{userId}/unfurls/{triggerId}
```